**What does a minimal startup call for the Zoom Meeting SDK on Windows look like?**

Fill an `InitParam` structure, pass it to `InitSDK`, and check that the returned `SDKError` equals `SDKERR_SUCCESS`. The example in the partner-built Zoom plugin's Windows Meeting SDK skill (Anthropic's knowledge-work-plugins repository) sets the web domain and support URL to `L"https://zoom.us"`, selects English, and sets `enableLogByDefault` and `enableGenerateDump` to true:

```cpp
#include <windows.h>
#include <cstdint>
#include <zoom_sdk.h>

using namespace ZOOM_SDK_NAMESPACE;

bool InitMeetingSDK() {
    InitParam initParam;
    initParam.strWebDomain = L"https://zoom.us";
    initParam.strSupportUrl = L"https://zoom.us";
    initParam.emLanguageID = LANGUAGE_English;
    initParam.enableLogByDefault = true;
    initParam.enableGenerateDump = true;

    SDKError err = InitSDK(initParam);
    if (err != SDKERR_SUCCESS) {
        std::wcout << L"InitSDK failed: " << err << std::endl;
        return false;
    }
    return true;
}
```